Claude Sonnet 5.6 undercuts the legacy Claude Sonnet 4.6 on price while matching its size limits. The current Sonnet model charges $2 per million input tokens and $10 per million output tokens, where Sonnet 4.6 charges $3 and $15. Both accept a 1M-token context window, and both list 128K tokens of max output on the synchronous Messages API. A developer picking between the two for a new project therefore gives up no context or synchronous output capacity by taking the cheaper Sonnet 5.6.